**Two questions to ask of an agent before it leaves Claude Opus 5.5**

Can the tool loop cope when a single response calls both a server tool and a client tool? Claude Opus 5.6 does this more frequently than Claude Opus 5.5. And does the agent store important tool results before they vanish? An agent that relied on advance notice will get none on Claude Opus 5.6, because only Claude Opus 5.5 receives a warning before old results are cleared by context editing, a beta feature.